**Q: What kinds of problems does the On-Call Kit's deploy-rollout triage reference cover?**

Five symptoms appear in `deploy-rollout.md`, a fictional worked example in anthropics/oncall-kit:

1. A stuck deploy, where the pipeline says "in progress" far past the usual window.
2. A post-deploy regression, where error rate or latency moved right after a rollout.
3. Deploy-notification silence: the deploys feed went quiet while changes are clearly landing, or deploys stopped and nobody was told.
4. Config that "reverted itself", meaning a manual fix vanished within hours.
5. A misbehaving rollout ramp, where the canary looks fine but the full ramp doesn't, or the ramp stalled between steps.